**Finding a resource and viewing its response during MCP testing**

To see precisely how a Model Context Protocol (MCP) server structures its response for a given resource, click that resource in the MCP Inspector's web interface. Where to look depends on the URI. One with a parameter, such as `docs://documents/{doc_id}`, belongs to a templated resource and is found under "Resource Templates". One without parameters, such as `docs://documents`, belongs to a direct resource and sits in the main "Resources" section.